**For Server-to-Server OAuth plus webhooks in the Zoom plugin for Claude, I assume the OAuth skill comes first, since you need a token before anything else. Correct?**

No, the OAuth skill is listed second. The "Server-to-Server OAuth With Webhooks" guide in the partner-built Zoom plugin, part of Anthropic's knowledge-work-plugins repository, names three skills in this order:

1. **zoom-rest-api**, for making server-side API calls using Server-to-Server (S2S) tokens.
2. **zoom-oauth**, for correctly minting S2S access tokens with `account_credentials`.
3. **zoom-webhooks**, for receiving events, handling URL validation and verifying signatures.

The first two skills cover the calls that your backend makes to Zoom and the tokens behind them. The third covers the events that Zoom sends to your endpoint.